Writing a temporary file just to upload it to the Claude Files API is unnecessary in Java. If the content is available as an open stream, here an `InputStream` named `in`, it can be handed over directly, and a byte array or a `Paths.get(...)` path works too. All three are accepted by `.file(...)` on `FileUploadParams.builder()` in the Anthropic Java SDK, used through `client.files()` without a beta header from version 2.56.0.

```java
FileMetadata meta = client.files().upload(
    FileUploadParams.builder()
        .file(in)
        .build());
```